An estimator's approval of a bid applies to the recommendation they saw, stored in `bid_decision_basis`, and not to a reversed one. So if a customer's reply reverses the bid/no-bid call, the reversal and its reason are stated, the decision and the affected line's decision return to `draft`, the change is written to `bid_decision_reset`, and the Gate 2 question is put again naming that change. A line is never priced on the older yes. Claude follows this procedure under the `rfq-to-quote` skill in Anthropic's Claude for Manufacturing plugin.